`structuredContent`, a field of tool results in the Model Context Protocol (MCP) specification version 2026-07-28, holds result data that the server produces. Despite the similar name, it is unrelated to the LLM feature called "structured outputs", which means schema-constrained model generation. The value in `structuredContent` comes from the MCP server that ran the tool.